**Reconnecting to a Managed Agents session in Java: I fetch history first and open the stream afterward, right?**

The order is the other way around. With Claude Managed Agents in the Anthropic Java SDK (beta namespace), open the stream first inside a try-with-resources block. The open stream buffers live events while you read the session's history with `autoPager()`. You start iterating the stream only once the history has been read.

```java
try (var stream = client.beta().sessions().events().streamStreaming(session.id())) {
    // 1. Stream is open and buffering
    for (var past : client.beta().sessions().events().list(session.id()).autoPager()) {
        // 2. record each past event's ID
    }
    for (var event : stream) {
        // 3. tail live events, skipping recorded IDs
    }
}
```

Iterating the stream directly in a `for` loop, as in step 3, needs Java SDK 3.3.0 or later.